# Decision guide: where the Claude apps gateway finds a user's groups

Setting `oidc.allowed_groups` in `gateway.yaml` limits Claude apps gateway sign-in to members of the listed groups, which only works when the identity provider (IdP) emits groups. The right companion setting depends on where the membership data lives.

**A top-level claim in the id_token.** `groups_claim` names it and defaults to `groups`. Microsoft Entra emits app roles under `roles`, so to use those, set `groups_claim: roles`.

**A nested claim.** `groups_claim` also takes an RFC 6901 JSON Pointer, for example `/resource_access/gateway/roles`.

**A list of objects**, such as one entry per application. Use `groups_jsonpath` in place of `groups_claim`, substituting your IdP's field names and ID:

```yaml
oidc:
  groups_jsonpath: $.user_authorization[?@.resource_id=='<id>'].permissions[*].name
```

Confirm first that each gateway replica runs v2.1.331 or later, since an older gateway fails to boot with this key.

**Only at the `/userinfo` endpoint.** Set `userinfo_fallback: true` (the default is `false`). Keycloak lightweight access tokens, the Okta org server, and ADFS minimal tokens need it. Userinfo only fills in email or groups that the id_token omits, and the id_token remains authoritative.

**Google Workspace.** Google's id_token carries no groups claim at all. Configure `google_groups`, which queries the Admin SDK Directory API. The resulting groups are group email addresses, and those are the values that `allowed_groups` and `managed.policies.match.groups` match.

Whichever route applies, `allowed_groups` compares values exactly and case-sensitively, so `Engineering` does not match `engineering`. Members of a nested group get in only if you list that nested group or configure the IdP to emit flattened membership.